**Logging in to Claude Code on a Mac over SSH**

Over an SSH connection to a Mac, a Claude Code login may end up in the file `~/.claude/.credentials.json`, mode `0600`, rather than in its normal place. A Claude Console login that creates an API key may fail outright in the same situation, and it keeps failing until writes are accepted again. Both results come from a rejected write, such as one caused by a lock, in the store that Claude Code normally uses for credentials on macOS: the encrypted macOS Keychain.